A board-game rules assistant is confined to publishers' sites. Its developer writes two tests to prove the restriction works, and each expects a failure when the agent touches a fan wiki. The test that opens a wiki link passes. The test that searches for wiki content fails, because no error ever arrives.

Both outcomes are normal in Claude Managed Agents, where the two web tools treat a host outside their own domain list (`allowed_domains` or `blocked_domains`) differently. `web_fetch` gives the agent an error: the `agent.tool_result` event has `is_error: true`, and its content names `url_not_allowed`. `web_search` silently leaves the excluded results out.

The fetch test can keep asserting on `is_error: true` and `url_not_allowed`. The search test needs rewriting to check that no fan-wiki host appears among the results, since there is no error to wait for.